**Q: We've run this part many times and have a current routing. Surely rfq-to-quote skips the design sign-off and prices it straight away?**

It skips the model but keeps the sign-off. In the rfq-to-quote skill of the Claude for Manufacturing plugin, a repeat part with a current routing gets no estimating model, and Gate 3 still runs: the estimator confirms the operation list and tolerance reading before pricing. The routing or the drawing may have changed since the last job. If the only routing on file is for an earlier revision, it counts as superseded. Step 7, the design step, then runs as though there were no routing, and the old routing is shown but never priced.